The developer of a wedding-planning app intends to modernize its lead agent in small steps: change the team format today, then copy over the venue helper, the catering helper and the advisor later. On Claude Managed Agents (beta) that plan backfires, because changing the `multiagent` type replaces the whole block, and any member left out takes its default.

Moving off the older `coordinator` type takes one `agents.update()` carrying everything. The old `agents` entries become `subagents.predefined_agents` in the same forms, and an advisor entry becomes the `advisor` member. As a Python SDK value, with workflows kept off for cost:

```python
multiagent = {
    "type": "multiagent_20261001",
    "subagents": {
        "type": "enabled",
        "predefined_agents": [venues.id, catering.id],
        "inline_agents": {"type": "disabled"},
    },
    "advisor": {"type": "enabled", "model": advisor_model},
    "workflows": {"type": "disabled"},
}
```

Here `advisor_model` holds the model from the old advisor entry. Omitting `workflows` would leave it enabled. Amazon Bedrock accepts only the `coordinator` type.